`CreateTaskResult` is the response in which a Model Context Protocol (MCP) server hands back an asynchronous task handle instead of a final `tools/call` result. SEP-2663, the Tasks Extension proposal created 2026-04-27, says a server MUST NOT return it until the task is durably created, defined as the point when a `tasks/get` for the returned `taskId` would resolve. In an eventually-consistent environment the server MUST wait for consistency before it responds. The proposal is Final and kept as a historical record, with authoritative requirements in the current specification.